A real estate counsel is about to put a large lease portfolio through a batch review and fears finding out at the end that a column was asking the wrong question. The `tabular-review` skill in the `corporate-legal` plugin, from Anthropic's `anthropics/claude-for-legal` repository, places checkpoints ahead of the full run.

Claude first confirms three things with her: which documents, which columns, and where the output goes. It then builds a typed schema, meaning a definition of the columns in which each has a fixed answer format, writes it to `.review-schema.yaml`, and asks her to confirm it. Next comes a sample run on 3–5 documents. Claude adjusts the schema after that sample and gets her confirmation again. Only then does the skill move on to the whole set of documents.